**Why Claude Fable 5.1 sometimes stops early on long tasks**

Claude Fable 5.1 can carry a very long task with little instruction about method, particularly when the goal is stated clearly. Complex asynchronous workloads, where nobody is present to answer the model, expose one habit worth correcting: the model may end its turn while work remains.

The early ending takes two forms. In the first, the model announces a step without performing it, closing with something like "Next, I'll …". In the second, it requests permission for a step that the original request already included, as in "Shall I apply this?". Either way the run pauses until a person types "continue" or "go ahead". Pair programming and similar human-in-the-loop work suit that rhythm, because a person is there to respond. An unattended job gains nothing from the pause, and the model's long-horizon capability goes partly unused.

Anthropic's remedy is a pair of additions to the system prompt:

* **The autonomy block.** This passage tells the model not to ask about work that was already requested and to carry out the next steps that it has stated. It begins by telling the model that the user is not watching in real time.
* **The "Delivering work" block.** This passage establishes the user's request as the scope of what must be delivered.

Both are recommended together. When the prompt has to stay short, the autonomy block is the one to keep, since it preserves most of the effect without its partner.

The autonomy block has a cost. It can also make Claude Fable 5.1 less inclined to ask about a request that is ambiguous, so a developer should test it on the application's own tasks and see whether that trade is acceptable.